An engineer building a team collaboration tool notices that brand-new users land on a blank panel, because they have not made anything yet. He needs words for that blank space.

A screen with no content to show is called an empty state, and the ux-copy skill in Anthropic's Design plugin structures its text in three parts: what this is + why it's empty + how to start. The skill's example fits a tool like his:

"No projects yet. Create your first project to start collaborating with your team."

Those two sentences tell the user that the panel holds projects, that it is blank because none exists yet, and that creating one is the way to begin. To get text for another blank panel, he describes it to the skill:

```
/ux-copy empty state for a shared files panel with no uploads
```